**Four tools for Paddle on the Claude marketplace**

Four tool names appear together on one Claude marketplace page: `execute`, `report_missing_tool`, `search`, and `show_metrics_chart`. That page, at claude.com/marketplace/plugins/paddle, describes a plugin for reading Paddle account data and taking actions on it. The four tools belong to a remote, hosted Model Context Protocol (MCP) server, which the page names the Paddle MCP server.